At 100,000+ records, a transcription history in the Zoom Video SDK for Web counts as large, and a request for it may produce a Promise in place of the records themselves. The transcription guide in the Zoom plugin for Claude handles both outcomes with an `instanceof Promise` check, awaiting only when a Promise comes back. The transcription client method that behaves this way is `getFullTranscriptionHistory()`, shown here in the `getHistory()` method of the guide's `TranscriptionManager` example class.

```javascript
async getHistory() {
  const history = this.transcriptionClient.getFullTranscriptionHistory();
  if (history instanceof Promise) {
    return await history;
  }
  return history;
}
```